Statistical Considerations, Section 9 of `FDA-Clinical-Protocol-Template.md`, comprises 9.1 Statistical Hypotheses, 9.2 Sample Size Determination, 9.3 Populations for Analyses and 9.4 Statistical Analyses. Subsection 9.4 begins with 9.4.1 General Approach and 9.4.2 Analysis of the Primary Efficacy Endpoint(s), and further subsections follow those two. The file is the protocol template of the clinical-trial-protocol skill in Anthropic's anthropics/healthcare GitHub repository.